Switching workspaces doesn't guarantee that a customer's requests will be accepted. After the customer's approval ends, the workspace without Enterprise Frontier Safeguards (EFS) can refuse those requests as well, so a platform on Claude Platform looks at how to serve customers without EFS ahead of time. A customer who holds their own bucket also gets asked before the switch happens. Together, the refusal check and the question to the customer are the preparation for moving traffic off EFS.